Marta teaches piano from her home and uses Claude Pro to draft lesson plans and recital programs. One evening she wonders how long Anthropic keeps the personal information connected to her account, and whether there is one fixed number of years.

For Anthropic's consumer products, the general rule is not a single number. Anthropic retains personal data for as long as reasonably necessary for the purposes and criteria outlined in its Privacy Policy, so that policy is where Marta should look. The rule covers Claude Free, Pro and Max, and also Claude Code when it is used from an account on one of those plans.

Her brother's company uses Claude for Work. Marta's answer should not be assumed to carry over to him: commercial products such as Claude for Work and the Anthropic API have their own, separate retention article in the Anthropic Privacy Center.